**Example of the allowlist for external origins in an MCP App?**

*Just need the JSON shape. API, CDN, one embedded site.*

MCP Apps are interactive interfaces inside a Claude conversation, and Claude blocks their external origins by default. You allow origins through `_meta.ui.csp`. This `_meta` object declares one origin of each kind:

```json
{
  "_meta": {
    "ui": {
      "csp": {
        "connectDomains": ["https://api.example.com"],
        "resourceDomains": ["https://cdn.example.com"],
        "frameDomains": ["https://editor.example.com"]
      }
    }
  }
}
```

The API origin goes in `connectDomains`, the CDN in `resourceDomains`, and the embedded site in `frameDomains`. Each field is an array of origins that start with their scheme. The object belongs on the content item that your `resources/read` handler returns for the `ui://` resource. For the `frameDomains` entry, Claude also has to allow that origin for your connector.